`BetaBrowserToolUseBlock` is a union type in Anthropic's beta Messages API (`/v1/messages`) whose members each represent one browser action. Every member has the same outer shape: `type: "tool_use"`, an `id` string, an `input` whose fields depend on the action, a `name` such as `"read_network"`, `"find"` or `"left_click"`, and `toolset_name: "browser"`. An optional `caller` of type `BetaToolUseCaller` records which party invoked the call: the model directly, or a server tool on its behalf.

```json
{
  "type": "tool_use",
  "id": "example_id_1",
  "name": "find",
  "toolset_name": "browser",
  "input": {"query": "search bar"}
}
```